Imagine a fallback that hands a half-finished agent session to Claude Fable 5.1 whenever the primary model is unavailable. If the primary is the newer Fable, the fallback model cannot read the thinking blocks already in the session, and neither could any other earlier-released model. Handing sessions upward works better: on the Claude API, and on Google Cloud Vertex AI where offered, earlier models' thinking blocks are readable by Claude Fable 5.2 (`claude-fable-5-2`).